Mermaid Chart's listing in the Claude marketplace carries a warning about trust. It reads: "Only use plugins from developers you trust. Anthropic does not control which tools developers make available and cannot verify that they will work as intended or that they won’t change." The notice appears alongside the description of the Mermaid diagram plugin and the list of its tools.